**Q: I'm new to this. Leadership wants Cowork switched off in Claude Desktop for our Claude for Government users. Do I set `coworkTabEnabled` in the profile we push to devices?**

No, leave that key unset. With Claude for Government, Claude Desktop follows **Product availability** on the Config page in the portal, so that is where to control Cowork, the app's agentic workspace. The same rule covers every key that turns Chat, Cowork, Code, or Advanced file analysis on or off, such as `desktopHome`, `coworkTabEnabled`, and `chatAdvancedFileAnalysisEnabled`. None of them belongs in the device profile. Product availability is part of the configuration that the app downloads for each user who signs in.